Three problems can each leave a Zoom app without its engagement context: an incomplete identity/context token path, SDK capabilities left out of `config`, or an app that is running somewhere other than Contact Center context. The partner-built Zoom plugin for Claude lists these as the likely causes under the symptom "Engagement Context Missing" in its Contact Center troubleshooting guide, which is titled "Common Drift and Breaks".